**Column widths question: how long can the names and descriptions of workflow runs and phases get?**

For dynamic workflows in Claude Managed Agents (beta), run names and phase names are cut to 64 characters, and descriptions are cut to 256 characters. A run is one execution of a workflow that the agent starts, and phases are the stages within it. If you store these values, 64 characters for a name and 256 for a description are enough. Longer text is cut to fit, so a name that seems to stop mid-word in your table may simply have reached the limit. Two long names that differ only after the 64th character would look identical, so key your records on `workflow_run_id` for runs rather than on the name.